Buried in an internal benchmarking harness is a regular expression that chops up Claude model IDs to guess which family each belongs to, so that test scores can be averaged by family. Nobody on the team trusts it.

The Models API made the guess unnecessary on October 1, 2026, when it added a `line` field. Responses from `GET /v1/models` and `GET /v1/models/{model_id}` began returning the model line that each model belongs to. Claude Opus 4.5 and Claude Opus 4.6, for instance, both report `opus`, so the harness can bucket them together by comparing that value, with no parsing of IDs.

One case needs handling. When a model belongs to no line, `line` is `null`. The harness should give such models their own bucket or skip them, and it should not assume that the field always holds a string.